An insurance-claims assistant on Claude Fable 5.1 replays its last request with no output allowed, hoping to keep the stored prompt alive during lulls. Some replays are rejected, and the developer wants to know which request settings clash.

That replay is a prompt cache keep-alive, sent with `max_tokens: 0`. The Claude API rejects it in the same combinations as cache pre-warming. On Claude Fable 5.2, Claude Fable 5.1 and their Mythos counterparts, three can come up:

- `stream: true`
- structured outputs (`output_config.format`)
- a Message Batches request

Forced `tool_choice` and `thinking.type: "enabled"` need no separate check, because these models already return 400 errors for them.

Streaming is the easy conflict: switch it off for the keep-alive. For structured outputs or batches, skip the keep-alive and use the 1-hour cache lifetime, `"ttl": "1h"` in `cache_control`.